**Q: I keep seeing "Refusing to apply edits ... a hook is configured for file edits in this session" when Claude Code publishes my artifact. What am I supposed to do about it?**

That depends on what happened next. The refusal concerns one-step updates, small file changes included in an artifact publish, which Claude Code blocks while a `PreToolUse` hook or mod is set on `Edit` or `Write`.

1. If Claude carried on, edited the file, and published it, you don't need to act.
2. If Claude stopped at the message, ask it to edit the file and publish.
3. If the message keeps returning, quit Claude Code and relaunch it.
4. If it shows up even after the relaunch, turn off one-step updates.